Suppose the score of a Claude-powered app on its eval has stalled, and sorting the leftover failures by cause reveals roughly twelve separate dimensions. No dimension accounts for more than two failures, and the artifact under tuning says nothing about any of them. That shape of result calls for a breadth pass in the hill-climbing loop: minimal coverage is drafted for all the uncovered dimensions in parallel and applied together, in place of another single-change round.